Security posture 404s in the Compliance API are charged to two limits in three situations: Security posture isn't available to the requested organization, the Security posture page has been turned off for that organization, or the endpoint doesn't serve that organization. In each case the 404 counts against the shared limit of 600 requests per minute per parent organization and also against the Security posture endpoint's own lower limit.